**Comparison: two things the Claude API can clear for you**

Long agent sessions collect stale reminders and bulky tool output. On Claude models with preserved thinking, pruning either one in your own code alters history that was already sent, which invalidates the thinking that follows. The Claude API has a beta mechanism for each.

| | One-turn reminder | Old tool results |
|---|---|---|
| Mechanism | Turn-scoped system message | Context editing |
| You send | `role: "system"` with `clear_at: "next_user_message"` | `context_management` with an edit of type `clear_tool_uses_20250919` |
| Beta header | `mid-conversation-system-clear-at-2026-08-21` | `context-management-2025-06-27` |
| What gets cleared | The reminder | Old tool results, including any images inside them |

A turn-scoped message looks like this:

```json
{
  "role": "system",
  "clear_at": "next_user_message",
  "content": "Give distances in kilometers in this answer."
}
```

Claude stops reading it once another user message arrives, and a message that has only `tool_result` blocks counts. The cleared reminder still belongs in your `messages` array with its wording intact, since deleting or rephrasing it makes the later thinking invalid. The exception is a reminder holding something you must remove, such as a secret or personal data.

Tool output follows the same principle. The time to truncate a long result or downscale an image is before it first goes out. Clearing, shortening or re-encoding it afterward in your own code invalidates the thinking after it.

If you don't send the reminder header, use an ordinary system message and leave it where it is. That message is never cleared, so each repeat adds to a growing pile. When the model accepts no system messages at all, put the reminder in the user message as a text block.